**Where do I put an image in the Claude Console?**

*I drag screenshots into claude.ai all day. Now my team has moved me to the Claude Console, and I'm not sure the same thing exists there. What are my options?*

In the Claude Console, open the Playground and add the image directly to any **User** message block. That is one of three routes to Claude's vision capability. The second is the one you already know, claude.ai, where you either upload an image as you would a file or drag and drop it straight into the chat window. The third is an API request, in which your code supplies the picture as an `image` content block. Vision is a stable feature.